`IZoomVideoSDKVirtualAudioMic` is the interface that a C++ class inherits from to act as a virtual microphone in the Zoom Video SDK for Windows. The Zoom plugin's example names its class `VirtualMic` and overrides four callbacks. Its header includes `zoom_video_sdk_interface.h` and applies the `USING_ZOOM_VIDEO_SDK_NAMESPACE` macro. An excerpt:

```cpp
#include "zoom_video_sdk_interface.h"

USING_ZOOM_VIDEO_SDK_NAMESPACE

class VirtualMic : public IZoomVideoSDKVirtualAudioMic {
public:
    void onMicInitialize(IZoomVideoSDKAudioSender* sender) override;
    void onMicStartSend() override;
    void onMicStopSend() override;
    void onMicUninitialized() override;
};
```